Comparing prices or checking whether a product is available and in stock means repeating one task on many websites. So does collecting ecommerce product data, product listings, job listings or real estate listings. Running a single task in parallel across those sites, for price comparison and shopping, is a capability of the web agent in TinyFish, a Claude marketplace plugin.